Stopping zero data retention (ZDR) for an end customer, meaning one of a vendor's own customers that Anthropic approved, is a two-step process on the Claude API. The vendor begins by telling the end customer. After that, it moves the customer's requests out of the workspace with ZDR and into the workspace with 30-day retention.